Some items in a Claude Tag API channel list read normally and carry ordinary-looking IDs, but turn out not to be regular Slack channels. Neither the form of the Slack ID nor any field on the object gives them away; the indication comes in the error message when a change is rejected. These items are group direct messages, which become set up once Claude is used in them. The Claude Tag API is a beta for Claude Enterprise organizations only.